While building an internal dashboard for a logistics firm, a developer added a panel meant to show the text of each message that Anthropic had flagged. He fetched a record from the Claude API, searched the JSON for message text, and found only identifiers.

Nothing went wrong. What he fetched was a compliance review case, the `BetaComplianceReviewCase` object returned by the beta Get Review Case endpoint, `GET /v1/compliance/review/cases/{case_id}`. A review case is a record of an organization's messages that Anthropic flagged and sent to the organization to review. By design it lists those messages by ID and leaves out their content.

The panel therefore can't be filled with message text from this object. He can still show what the case does carry, such as its `status`, its `policy_categories` and the entries in `transcripts`. Reading the case takes an Admin API key with the `read:compliance_review_cases` scope.